An engineer at a logistics firm is designing an in-house catalog of Model Context Protocol (MCP) servers. He has sketched his own endpoints, then realized that every MCP host application would need custom code to read them.

A shared interface already exists. Besides its public REST API, the MCP Registry (currently in preview) defines an OpenAPI spec that other MCP registries can implement, giving MCP host applications a standardized interface. Many downstream aggregators, such as server marketplaces, are expected to implement it. Private MCP registries can implement it too, and doing so lets them benefit from existing host application support. The engineer should drop his custom endpoints and build his catalog as a private MCP registry that implements this OpenAPI spec, published in the modelcontextprotocol/registry repository on GitHub.